A QA engineer, Noor, needs a realistic fixture so that unit tests for her team's admin tool can run without calling the network. The tool fetches a plugin marketplace for a Claude Enterprise organization, and she does not want to guess at the string values.

The example response of Get Plugin Marketplace (`GET /v1/organizations/plugin_marketplaces/{marketplace_id}`), in the Claude API's Plugins API, supplies real ones. This excerpt shows five of its fields:

```json
{
  "default_installation_preference": "auto_install",
  "owner": {
    "type": "organization"
  },
  "source": "directory",
  "sync_status": "success",
  "type": "plugin_marketplace"
}
```

The object's `type` is `"plugin_marketplace"`, while `owner.type` is `"organization"`. The example marketplace has `"auto_install"` as its `default_installation_preference`, `"directory"` as its `source` and `"success"` as its `sync_status`. These describe one example marketplace, so Noor can use them in the fixture without treating them as a complete list of possible values.